`delivery_health.traces.last_error` on `anthropic_beta_telemetry_destination`, in the Anthropic Terraform provider, describes the most recent failed delivery to an OpenTelemetry destination. Example messages are `temporary DNS failure`, `TLS failure`, `timeout`, `connection failure`, `invalid address`, `HTTP error (status 503)` and `redirect (status 301)`. The message is `invalid address` both for a hostname that doesn't exist and for an address that isn't publicly routable. It never contains the endpoint's response body, a header value, a network address or TLS details.